**So to receive video callbacks in the Zoom Meeting SDK, my class implements the event interface and registers itself on the video controller, correct?**

Correct, and that is the pattern in `CameraControlManager`, the Zoom plugin's complete camera control example for the Windows Meeting SDK. The class derives from `IMeetingVideoCtrlEvent`, the interface that declares the video callbacks. Its `Initialize` method gets the `IMeetingVideoController` from the meeting service with `GetMeetingVideoController()` and, if the pointer is not null, passes itself to `SetEvent(this)`:

```cpp
class CameraControlManager : public IMeetingVideoCtrlEvent {
private:
    IMeetingVideoController* m_videoCtrl = nullptr;
public:
    void Initialize(IMeetingService* meetingService) {
        m_videoCtrl = meetingService->GetMeetingVideoController();
        if (m_videoCtrl) {
            m_videoCtrl->SetEvent(this);
        }
    }
    // ... callback implementations
};
```